# Interview questions on Claude cost control, with model answers

**"Your tasks come with tests. Which effort level is cheapest?"**
No fixed level is. When an outcome is checkable, run everything at a low setting of the effort parameter and send only the failures through again at a higher one. For Claude Opus 5.5 on a SWE-bench Pro subset, Anthropic calculated about $0.17 USD per task for `low` then `high`, about $0.24 USD for `medium` then `high`, and $0.29 USD for `high` throughout. The re-run costs count the failed first attempts; at `low`, 13% of tasks failed.

**"So escalation makes the agent smarter?"**
Barely. Both escalating policies solved about 97% against 95.3%, and the second attempt explains most of that: giving a `high` run's failures another try at `high` scores about the same, at greater expense. The saving is the benefit.

**"When would you refuse to use it?"**
I would refuse without a dependable failure signal, because bad work that the checker passes is never re-run. Latency is the other concern: a first-pass failure takes the wall-clock time of two runs.

**"What stops one Claude Managed Agents session from overspending?"**
A session budget does. The platform enforces it against list cost, metered from tokens, web searches and the session's running time, on any model with a list price.

**"Isn't that what `max_tokens` does?"**
`max_tokens` governs how long one response can be, and a session budget governs a whole session's spend. The workspace spend limit is the last backstop behind the two.